`GetBatchInference` authorizes two routes on Claude Platform on AWS:

```text
GET /v1/messages/batches/{id}
GET /v1/messages/batches/{id}/results
```

The first returns batch metadata, and the second downloads the batch results. Three managed policies include this IAM action through their `Get*` wildcards: `AnthropicReadOnlyAccess`, `AnthropicInferenceAccess` and `AnthropicLimitedAccess`. A principal given the action is therefore authorized for the output of a batch as well as its metadata.